**Following a pointer from overview to detail**

An overview file that points to reference files lets Claude pick one and leave the rest. In the Agent Skill `bigquery-skill/`, that overview is `SKILL.md`, and the `reference/` folder holds `finance.md` for revenue metrics, `sales.md` for pipeline data and `product.md` for usage analytics. A revenue question sends Claude from the overview to `reference/finance.md`, read via bash, while the two remaining files cost no context tokens. Selective loading of this kind, enabled by keeping Skills on a filesystem, is progressive disclosure.